# Enterprise Frontier Safeguards: what onboarding a customer involves

A platform that serves Claude to its own customers and offers Enterprise Frontier Safeguards (EFS) needs Anthropic's approval customer by customer. The object that Anthropic approves is the customer's user profile, and onboarding is the process of requesting that approval. Before approval arrives, Anthropic can refuse the customer's requests in a workspace with EFS on.

## The standard flow

Onboarding opens with three steps:

1. Check that the customer is eligible.
2. Create the customer's user profile and mark it as eligible.
3. Wait for Anthropic to approve it.

## What must be in place first

Four prerequisites support these steps. The platform's organization has to be set up to offer EFS. It needs the newest version of Anthropic's eligibility list. It also needs the matching script with its instructions, which the Anthropic account team supplies. Finally, it needs a credential for onboarding calls, with the Developer role or higher, from the organization that carries the customers' traffic.

Access to the eligibility list comes after two events: the platform is approved, and it has accepted the EFS terms. The list is versioned, and the platform should download each version a single time and store that version's ID. The requests for doing so are the same ones used for zero data retention (ZDR).

## The exception for direct applicants

Some platforms are told by Anthropic that their customers apply directly to Anthropic. Such a platform needs neither the eligibility list nor the matching script. A separate flow for customers who apply to Anthropic takes the place of all three steps above: the eligibility check, the marking and the wait for approval.